`/draft-response`, the skill in Anthropic's customer-support plugin that drafts replies to customers, handles the length of escalations and executive messages in opposite ways. An escalation response may be as long as it needs to be thorough, provided that it is well-structured with headers. Executive communication follows the rule "Shorter is better": 2-3 paragraphs at most, and data-driven.